It's grant season at a university research office, and staff keep asking for more Claude usage than their cap allows. Ngozi, who handles the office's tooling, wants to pull those asks into her own dashboard and say yes or no from there.

The spend limit increase requests resource of the Claude Enterprise Admin API is built for working that queue of member-submitted requests for a higher limit. It has four endpoints:

```
GET  /v1/organizations/spend_limit_increase_requests
GET  /v1/organizations/spend_limit_increase_requests/{id}
POST /v1/organizations/spend_limit_increase_requests/{id}/approve
POST /v1/organizations/spend_limit_increase_requests/{id}/deny
```

Her dashboard lists requests with the first endpoint and fetches a single one with the second, getting the context needed to decide. It then calls `approve` or `deny` with that request's ID. The API is in public beta and requires a Claude Enterprise plan with usage credits enabled.